Every request for one customer of a recipe-planning app suddenly fails, while other customers are fine. The developer finds that a database migration put the app's own customer number in the column that should hold the identifier Anthropic issued.

That identifier is a user profile ID, the `uprof_` value that attributes a request to an end customer. It's checked on each request by the Claude API, Claude Platform on AWS, Claude Models on Google Cloud (Anthropic managed), and Microsoft Foundry deployments hosted on Anthropic. A failed check yields a `400` error of type `invalid_request_error`, and a malformed ID is one cause. Restoring the `uprof_` value fixes this case. On those platforms the check also allows a test: send a request with `not-a-profile` as the ID, then with a real one. A `400` followed by a success shows that the API reads the ID on that path.